**Reaching Claude from anywhere on a computer**

Someone who wants to start a request to Claude from wherever they are on their computer can use quick entry. For Mac users, quick entry additionally supports dictating and sending screenshots. The chat itself is the same one people use elsewhere, now running on their own machine. Both the chat and quick entry come with the Claude desktop app.